**Deciding on model, system and skills at creation time**

One session may call for a different skill set, another model, or a `system` value unlike the saved agent's. That choice has to be made when the session is created, because afterwards Claude Managed Agents (beta) lets only the agent's `tools` and `mcp_servers` be edited. The mechanism for giving a new session its own `model`, `system` or `skills` is called agent configuration overrides.